RNA velocity needs separate counts of spliced RNA (mature mRNA, introns removed) and unspliced RNA (newly transcribed, with introns). When the starting point is BAM files from Cell Ranger, the veloVI workflow in the scvi-tools skill of Anthropic's bio-research plugin obtains those counts as layers of a loom file. The command that writes that file is `velocyto run10x /path/to/cellranger_output /path/to/genes.gtf`, which runs velocyto on the Cell Ranger output.